While tidying an older repository, a platform engineer finds a `.claude/commands/` folder holding shortcuts that a former colleague wrote for Claude Code. Her newer projects keep such things somewhere else. She wonders whether the old ones have stopped working, and where to put the standup-summary shortcut she plans to add.

The existing folder is fine to leave in place for now: `.claude/commands/` is a legacy path, and Claude Code still supports it. Skills are the recommended form, though, so her new shortcut should be a skill. A skill packages a repeated multi-step prompt as a named command, defined in a `SKILL.md` file; a `/ship` skill, for instance, lives in `.claude/skills/ship/`.

To add hers, she asks Claude Code using the pattern `make me a /[name] skill that [steps]`, and Claude Code writes the `SKILL.md` file.